A language school's administrator, Layla Ramirez, notices that its search ads run at night, show in cities the school does not serve, and cost more per enrollment than she can accept. She wants to tighten the settings without clicking through every menu.

In Google Ads, Windsor.ai for Paid Media, a plugin in the Claude marketplace, can set budgets and bidding strategies, including target CPA (cost per acquisition), target ROAS (return on ad spend) and max CPC (maximum cost per click). It can also set locations, languages and ad schedules. Layla's three problems map onto those settings: an ad schedule for the hours, locations for the cities, and a target CPA for the cost per enrollment. The listing notes that Claude asks the user to confirm each change.